Creating, updating or archiving a workspace on Claude Platform on AWS does not have to be done through API calls. Someone who prefers a console can make these changes in the AWS Console. The Claude Console is a second console option, available for this work to users with the Admin role. For programmatic management, such as provisioning from a CI/CD role, the same three workspace operations are available through the Admin API.